Elena, a freelance data engineer, has just cloned an example project and wants to know what to do once before she can chat with her agents from her own machine.

For Anthropic's MCP server quickstart for Claude Managed Agents (`managed-agents/mcp-server-typescript`), the one-time local setup covers authentication and an environment, which the server needs because `sessions.create` takes an `environment_id`:

```bash
ant auth login            # or: cp .env.example .env and set ANTHROPIC_API_KEY
printf 'CLAUDE_ENVIRONMENT_ID=%s\n' \
  "$(ant beta:environments create --transform id --raw-output < environment.yaml)" >> .env
```

The first line signs her in through the `ant` CLI, and an API key in `.env` is the alternative. The second creates the environment defined in `environment.yaml` and appends the returned ID to `.env` as `CLAUDE_ENVIRONMENT_ID`. Optionally, she can list the agent IDs that should be reachable in `ALLOWED_AGENT_IDS` in `.env`.